**`claude --add-dir` with a mapped drive on Windows**

`--add-dir` adds a working directory when Claude Code launches, and on Windows it is how you bring in a network share once the share is mapped to a drive letter. In PowerShell:

```powershell
net use Z: \\server\share
claude --add-dir Z:\
```

Mapping is needed because Claude Code (v2.1.257 and later) refuses UNC paths like `\\server\share`, while mapped drive letters don't count as network paths. Pass the drive at launch, since a drive letter added mid-session does not yet carry remote-read trust.